**Q: First time using the Claude Python SDK. Where do I put my API key?**

Put it in the `ANTHROPIC_API_KEY` environment variable. A Developer API key is the secret you create in the Claude Console to call Claude, and both the SDK and the CLI look for it in that variable. In Python, constructing the client with no arguments is enough. When your code fetches the key itself, for instance from a secrets manager, hand it over through the `api_key` argument:

```python
client = Anthropic()  # reads ANTHROPIC_API_KEY

# Or supply the key explicitly:
client = Anthropic(api_key=key_from_your_secrets_manager)
```

Here `key_from_your_secrets_manager` stands for a variable holding the value your code loaded.